**Legacy ZDR workspace: effect of an Admin API attach**

Legacy Zero Data Retention (ZDR) ends for a workspace when you attach a customer-owned bucket to it through the Admin API, because the attach moves that workspace to Enterprise Frontier Safeguards (EFS, in beta). The move isn't always accepted. If the request fails and its `message` says that the workspace can't move to your own storage, create a workspace with the bucket already attached, using the same `inference_data_privacy` settings in a Create Workspace request.